With CMEK (customer-managed encryption keys), data that Claude stores can be encrypted under a key that the customer keeps in its own cloud. Anthropic applies that key to certain data at rest, and depending on the product some data stays under Anthropic's own key. The customer keeps three abilities throughout: it can rotate the key, audit the key's use, and remove Anthropic's access to it.